**We deploy across AWS, Google Cloud, and Microsoft. Where is the thinking-block prefix check listed as supported, and is it preview anywhere?**

It's listed as stable on all seven of its platforms. The prefix check is the test that models with preserved thinking, such as Claude Opus 5.6, apply to requests returning thinking blocks, confirming that `system`, `tools`, and earlier messages are unchanged. Apart from the Claude API itself, the list has three AWS entries: Amazon Bedrock, Amazon Bedrock (bedrock-runtime), and Claude Platform on AWS. Google Cloud has two: Claude Models on Google Cloud (Anthropic managed) and Claude Models on Google Cloud (Google managed). Microsoft Foundry is the remaining one. Each of your three clouds appears there, so keep your request code append-only in every deployment.